Marta administers Claude for an architecture firm. Project leads often invite outside engineers to artifacts, and she has been keeping a spreadsheet of those invitations by asking around each Friday. The Claude Compliance API already records them in the activity feed at `GET /v1/compliance/activities`. Four activity types cover invitations to people outside the organization: one each for an invitation being created, accepted, revoked, or given a different access level.

```
GET /v1/compliance/activities?activity_types[]=claude_artifact_invite_created&activity_types[]=claude_artifact_invite_accepted&activity_types[]=claude_artifact_invite_revoked&activity_types[]=claude_artifact_invite_role_updated
```

All four are recorded in the organization of the artifact's owner, so Marta finds them in her firm's feed when a colleague owns the artifact. A page of results can hold fewer than `limit` activities while `has_more` is `true`, so her script keeps paging until `has_more` is `false`.